**Decision guide: choices to make when setting up CKEditor 5 with the CKEditor plugin for Claude**

Teams adding the CKEditor 5 rich-text editor to a JavaScript project face a handful of choices, and the CKEditor plugin for Claude, found in the plugin marketplace on claude.com, addresses each of them.

**Which framework, if any?** The plugin's listing says it guides setup in plain (vanilla) JavaScript as well as in popular frameworks, including Svelte, Nuxt, Next.js, Angular, Vue and React. For a framework project, the plugin's workflow includes wiring up the framework wrapper.

**Which editor type?** CKEditor 5 can be set up as one of several editor types. The plugin helps select among five: Classic, Decoupled, Inline, Balloon and multi-root.

**Which install method?** The editor can be brought in through npm, from a CDN, or as a ZIP, and the plugin helps choose among these three routes.

**Free or premium?** CKEditor 5 has a free edition under the GPL and a premium edition, and the plugin sets license keys for both. Its support for premium features includes collaborative editing, track changes and AI writing assistance. A project that wants any of those three is looking at the premium side of this choice.

**What goes in the editor?** Configuring CKEditor's plugins and toolbar items, and loading its CSS, are also part of the workflow that the plugin handles.